# How to add a morning summary and a Friday digest with Claude Tag

Two Claude Tag routines (jobs that Claude runs on a schedule) give a Slack channel a daily list of what needs action and a weekly record of what happened. Each takes one message, sent in the channel to be summarized.

**1. Decide on times and a timezone.** Claude Tag schedules run in UTC, so write the timezone into every routine message. Phrases such as "9am Pacific" and "3pm Eastern" are enough.

**2. Send the daily standup summary.** This routine posts a morning rollup before the team starts the day.

```text
@Claude every weekday at 9am Pacific, post a summary of open threads in this channel and anything that looks like it's waiting on someone.
```

Keep the words "waiting on someone" when you adapt the message. They make the rollup bring out actions, where a plain request for a summary would only recap the threads.

**3. Send the weekly channel digest.** This one produces a single recap at the end of each week, so the channel has one place to see what happened.

```text
@Claude every Friday at 3pm Eastern, post a digest of this week in this channel: what got decided, what's still open, and anything waiting on someone.
```

The three items after the colon define the content of the digest: decisions, open items, and things that are held up on a person.

**4. Follow up on a post.** If a summary or digest raises a question, reply under that post and mention `@Claude` in the reply. The same method works for any routine post.